Once a Zoom request has been routed to a virtual-agent workflow, the remaining work may be embedding Zoom Virtual Agent on the web, wrapping it for Android or iOS, syncing a knowledge base, handling the lifecycle, or troubleshooting. The partner-built Zoom plugin for Claude, found in the anthropics/knowledge-work-plugins repository on GitHub, has a reference skill meant for that stage. The skill is named `build-zoom-virtual-agent`, and it is invoked with this slash command:

```
/build-zoom-virtual-agent
```